ListThreads, GetThread, ArchiveThread, ListThreadEvents and StreamThreadEvents make up the session thread endpoints of the Claude Managed Agents beta, which cover per-subagent event streams in multiagent sessions. Four of the five use `GET`. ArchiveThread is the one that uses `POST`:

```
POST /v1/sessions/{session_id}/threads/{thread_id}/archive
```